**Our request logger expects PATCH for edits, and I figured RBAC groups get archived like workspaces do. Is either true for the Anthropic TypeScript SDK?**

Neither holds. An update to an RBAC (role-based access control) group goes out as a POST, and a group is removed with `delete` rather than archived. All three single-group methods address /v1/organizations/rbac_groups/{rbac_group_id}.

```ts
const group = await client.organization.rbacGroups.retrieve(rbacGroupID);
const updated = await client.organization.rbacGroups.update(rbacGroupID, { ...params });
const deleted = await client.organization.rbacGroups.delete(rbacGroupID);
```

`retrieve` is a GET and `update` is a POST, and both return an `RBACGroup`. `delete` sends a DELETE request and returns a `DeletedRBACGroup`. Of the three, only `update` takes a params object; the other two need just the group ID.